The `trade-study-report` skill in Claude for Manufacturing writes its decision memo in the plant's own memo template when one was captured during `onboarding`, the plugin's setup skill. The reason is that a trade study enters the design record and is defended in a review, so it must arrive in the shape that record expects. With no template, the skill takes its format from prior trade studies, and failing that uses a neutral structure. It names which format it used.